Customer-owned storage, part of Enterprise Frontier Safeguards (EFS, in beta), keeps a Claude workspace's Sealed Safety Data in a bucket in your own cloud account. On Amazon S3, the setup consists of three things in your AWS account: the bucket, an AWS KMS key, and IAM roles. If you deploy with CloudFormation or Terraform, a single file creates all three. If you use your own tooling instead, you create the bucket, the key and the roles yourself.